Oksana's agent writes database migration plans that are graded against a strict checklist. She notices that it stops after three rounds of grading and fixing, sometimes with a few items still unmet, and she wants to allow more attempts.

She is seeing a default in the Claude API's beta Managed Agents. A `user.define_outcome` event, sent in the `initial_events` of Create Deployment (`POST /v1/deployments`), has an optional `max_iterations` field. It sets how many evaluation-to-revision cycles run before giving up. The default is 3 and the maximum is 20.

```json
{
  "type": "user.define_outcome",
  "description": "A migration plan for the orders table",
  "rubric": {"type": "file", "file_id": "YOUR_RUBRIC_FILE_ID"},
  "max_iterations": 8
}
```

With this value the session has up to eight cycles. Oksana can raise the number as far as 20, but no higher.